Forty kilos of salmon arrived at a restaurant that had cancelled the request. The chef had interrupted the Claude agent while the manager was tapping Approve, the approval returned HTTP 200, and the purchasing app placed the order.

The app uses Claude Managed Agents, and ordering is a custom tool that the app executes. It followed the basic sequence: send `user.tool_confirmation`, run the tool, send `user.custom_tool_result`. A client that does only this still runs a call that an interrupt closed during approval, because the confirmation for a closed call also returns 200.

The reliable signal is on the event stream. The server echoes the client's `allow` there, and a closed call gets no echo. A client that real users depend on should run the tool only once that echo arrives. The echo can wait for the turn's earlier calls, so the app answers those without waiting for it.